An engineer prototyping a maintenance assistant for a bottling plant copies a software archive onto a lab computer whose firewall blocks outbound traffic. He expects the archive to be all he needs, but the first build can't fetch what it depends on.

The Docker Compose stack of self-hosted Claude Managed Agents, which runs the server, database, and workers on one development machine, needs network access on its first start. The first build pulls from three places: Docker Hub, the Alpine package repositories, and GitHub releases. He has the firewall opened for all three and then builds and starts the stack again from the archive's `compose` directory:

```bash
docker compose up --build -d
```